**Sending traffic ten minutes after creating an EFS workspace**

*Our provisioning script creates a workspace with Enterprise Frontier Safeguards (EFS) on, and customers start calling it about ten minutes later. Is every staff access logged from request one?*

That isn't guaranteed. In the organization that carries your EFS customers' traffic, a workspace created with EFS on has Access Transparency on before its first request. Access Transparency is the Compliance API record of Anthropic personnel's access to your data, and its recording can begin as much as 2 hours after it turns on. New workspaces aren't exempt from that delay, so access during those hours might get no record, and ten minutes falls inside that window. This applies on Claude Platform, Claude Platform on AWS, and Claude Models on Google Cloud (Anthropic managed).